**Can one Claude Code subagent find problems and a second one fix them afterward? How do I hook them together?**

Ask Claude to use them in sequence, which is known as chaining subagents. It suits multi-step workflows. Claude sits in the middle: the first subagent finishes its task and returns results to Claude, and Claude passes the relevant context on to the next subagent. With subagents named `code-reviewer` and `optimizer`, the request would be:

```text
Use the code-reviewer subagent to find performance issues, then use the optimizer subagent to fix them
```

Here Claude receives the reviewer's findings first and then hands the relevant parts to the optimizer.